**Briefing: what the ceiling in openshell-policy leaves uncovered**

The openshell-policy quickstart in anthropics/claude-quickstarts limits the network access of Claude Managed Agents sessions whose tools run in NVIDIA OpenShell sandboxes. The limit is a ceiling, a signed file per kind of agent. Three matters fall outside it, and an operator has to handle them separately.

**Routes that bypass the sandbox.** The `web_fetch` and `web_search` tools and MCP servers run on Anthropic's side, so no sandbox policy applies to them. An agent under a ceiling should have both tools off and no MCP servers. The dispatcher, the service that decides each session's policy, enforces this. It reads the agent as that session resolved it, overrides included, and refuses the session if any of them is on. An operator can accept them by setting `profiles.<name>.outside_routes: true`, which also accepts a way out that the ceiling does not govern.

**Tool permissions and spending.** The demo shows the sandbox as its control. Its agent keeps `bash` on the toolset's default `always_allow`, and its sessions carry no budget. The README advises setting both for your own agents, as the security guide describes.

**Tool calls in the record.** The quickstart's files cover policy and connections. Every decision, grant, promotion, shrink and stop appears in `make status` and `state/ledger.jsonl`, and `state/denied/` keeps the connections that OpenShell refused, up to 5 MB a session. None of these files records tool calls. Those live in the session's own event stream, and the session id is the key that joins that stream to the quickstart's files.